**Is scripted tool use locked to one host?**

A film festival's scheduling assistant checks venues, runtimes and guest availability one lookup at a time. The lead developer wants Claude Opus 5.6 to write a single script that does all the checks, but assumes the idea works only on Anthropic's servers.

That assumption is wrong. The pattern, called programmatic tool calling, has Claude write code that calls the developer's tools, and it is generalizable. There are three implementations:

- **Anthropic-managed execution**, where Anthropic runs the sandbox. It requires the code execution tool at version `code_execution_20260120` or later, on a supported model and platform.
- **Client-side direct execution**, where the festival's application runs Claude's code locally, outside a sandbox.
- **Self-managed sandboxed execution**, where the code runs in a restricted container that the team builds and maintains.

The last two run on the festival's own infrastructure.